Moving a Claude-powered worker from an EC2 instance to a Lambda function, an ECS task, or an EKS pod does not call for a different federation approach, provided the identity token is fetched with the workload's ambient AWS credentials. In all four environments the token is AWS-signed, follows OIDC, and states the caller's IAM identity. The AWS STS API that issues it for Claude Workload Identity Federation is `GetWebIdentityToken`.